# Decision guide: the passed engine or the launcher's own copy of Claude Code?

A corporate launcher is the program through which an organization starts Claude Code. For Code sessions in Claude Desktop on 3P, it receives the path of a Claude Code engine.

**Start from the default.** Run the engine at the path that Claude Desktop passes, not another copy, and pass on the environment variables received. Without them, Claude Code misses some "Always applied" keys, and some features that those variables turn off remain on.

**Must the launcher run its own copy, such as one in a container image?** On an SSH host, Claude Desktop accepts the version that it passed and up to 30 patch releases after it, but no pre-release build and no release that needs a newer Claude Desktop. Some Claude Desktop versions also accept earlier releases.

**Does that tolerance apply to you?** Only the exact passed version is accepted if any answer is yes:

- Is the launcher on the device itself?
- Is `sshHostProgramsPreinstalled` set to `true` on the device?
- Does the device's configuration come from the Enterprise Admin Console?
- Is Claude Desktop older than 18.35363.0?

**An own copy brings two duties.**

1. Update the copy before devices update, since any Claude Desktop update can raise the version that it passes. The Claude Desktop release notes list the `Bundled Claude Code version` under each release.
2. Pass on every option and every environment variable. Before its first message to a release other than the passed one, Claude Desktop verifies that `--settings` and `--managed-settings` reached Claude Code and that Claude Code's usage analytics are off. On failure it stops the process and shows the card `Your organization's launcher started a different Claude Code version`, whose details identify the failed check.